If a project holds five workspaces and an administrator grants one role to a service, that role applies in all five on Claude Models on Google Cloud (Anthropic managed). The service picks which of the five a given call goes to by naming it in the request's base URL. The broad reach comes from where permissions are attached on this platform: they are identity and access management (IAM) roles granted on the Google Cloud project.